Discovery holds, document review prep and case briefings belong to Litigation Support, while data protection regulations, DPA (data processing agreement) reviews, data subject requests and regulatory monitoring fall to Privacy / Compliance. Product reviews, terms of service, privacy policies and IP (intellectual property) matters are Product Counsel work, and contract negotiation, vendor management and deal support are Commercial Counsel work. These four in-house roles are the target personas of Anthropic's Legal Productivity Plugin.